**`CLAUDE_CODE_DISABLE_1M_CONTEXT` delivered by a Claude apps gateway**

Setting `CLAUDE_CODE_DISABLE_1M_CONTEXT` to `"1"` in a Claude apps gateway managed policy's `env` block turns off 1M context. Claude Code then treats every model as having a 200K window.

```yaml
managed:
  policies:
    - match: {}
      cli:
        env:
          CLAUDE_CODE_DISABLE_1M_CONTEXT: "1"
```

In interactive sessions the variable takes effect only after each developer approves it in the security approval dialog.